**How can I tell whether I've fetched all of an organization's roles?**

*So my export script calls the Claude Compliance API roles list once and writes the file. A colleague says I might be missing some. What should I check?*

Check `has_more`. In a List Compliance Roles response (`GET /v1/compliance/organizations/{org_uuid}/roles`), that boolean tells you whether further records exist beyond the set you just received. If it is `true`, take the `next_page` token from the same response and send it as the `page` query parameter on your next request. Repeat until `has_more` is `false`.

```json
{
  "has_more": true,
  "next_page": "cGFnZV90b2tlbl9leGFtcGxlXzE3MzQ1Njc4OTA="
}
```

Because `next_page` can be a string or null, your script should handle the null case. Pass the token along unmodified, since it is opaque and its format may change without notice.